**Nine skill areas for voice agents**

Assistants, prompts, tools, calls, squads, phone numbers, webhooks, structured outputs and simulations are the nine subjects covered by the skills in one Claude marketplace plugin for voice AI agents. A user with a task involving phone numbers, webhooks or simulations on Vapi will find each of those topics in that list. The skills are packaged together with the Vapi connector, and the connector plus the skills make up the Vapi plugin for Claude.